**What does `verification_program_role_invite_sent` mean? Saw it in our Claude activity log.**

That activity type in the Claude Compliance API records that a person was invited by email to hold a role in your organization's verification program. The event marks the sending of the invitation. It differs from `verification_program_application_created`, which is logged when an organization applies to a verification program.

To list only these email invitations, filter `GET /v1/compliance/activities` by type:

```
GET /v1/compliance/activities?activity_types[]=verification_program_role_invite_sent
```

Matching records come back in the response's `data` array with `type` identifying the activity, newest first unless you set `order=asc`.